**When part of a multi-action desktop turn fails, should I flag the whole thing as an error so Claude starts over?**

No, report each action separately. For a batch (several `tool_use` blocks in one response) from Claude's `computer_toolset_20260801`, there are three kinds of `tool_result`:

- An action that succeeded gets its normal result.
- The action that failed gets `is_error: true` and text describing what went wrong.
- Every action after it gets `is_error: true` and the fixed halt text `Not executed: an earlier computer action in this turn failed.`

The distinction is what the model works from. A model using the toolset, such as `claude-opus-5-6`, reads which actions went through, which one broke and which were skipped, then replans on its next turn.